`## Commerce agent decision record` is a heading that the commerce-builder plugin for Claude Code, from Anthropic's anthropics/commerce-agents repository, uses in a project's `CLAUDE.md`. Two commands write under it: `/scaffold-commerce-agent` and `/review-commerce-agent` record there what they learned. The other two commands, `/add-commerce-flow` and `/author-commerce-evals`, read that record instead of asking the user again.